The `multiagent` roster in Managed Agents is where a subagent for cheaper-model work is set up. A roster entry provides the subagent that takes a sub-task on a less expensive model, while the main loop remains on a single model. This matters for prompt caching, because switching models mid-session invalidates the cache, and delegating through the roster avoids that switch in the main loop.